**Syntax for emptying a Claude Tag Bundle's plugins from Go, Java, and the CLI?**

Send an empty list to Update Bundle Plugins in the Claude Tag API (beta, Claude Enterprise organizations only). In Go, set `PluginIDs` to `[]string{}`. In Java, set `pluginIds` to `List.of()`. In the CLI, pass `--plugin-id '[]'`. Other clients use `[]`, which gives this JSON body:

```json
{"plugin_ids": []}
```

Omitting the field is different, since it leaves the Bundle's plugins exactly as they were. Be sure before you clear the list, as removed plugins can't always be added back through the API.